**Q: New to Claude Code. Is there one command that looks over the add-ons I installed and tells me what to switch off?**

Yes, `/doctor`. Type it at the prompt of a Claude Code session on your own machine:

```text
/doctor
```

The `/doctor` checkup lists each skill, MCP server, and plugin that you installed as a user, and it recommends disabling the ones that were not used. For plugins this matters because an enabled plugin can add tokens to every session, including sessions that don't use it, and those tokens count against your usage.